**Q: My Claude Code release gate is a bash script that parses everything with jq. If jq is missing on someone's machine, or a different jq is picked up first, how do I keep the gate shut?**

In a PreToolUse hook, the script that runs before a tool call, exit code 2 blocks the call. Route every `jq` error there, and call `jq` by absolute path so one earlier on PATH is never used:

```bash
jq=/usr/bin/jq
fail() {   # exit code 2 blocks the call
  echo "Release gate: jq failed, so this release is blocked. Tell the platform team." >&2
  exit 2
}
input=$(cat)
tool=$("$jq" -r '.tool_name' <<<"$input") || fail
```

If `jq` is missing or exits with an error, the script prints its message on stderr and blocks the release. The script still runs with the session's environment, which an engineer can change.